**The Wispr Flow integration for Claude has four task tools, with no delete among them. True?**

True. The tool list on the Wispr Flow page in the Claude marketplace shows exactly four task tools:

```
add_task
get_task
search_tasks
update_task
```

None of the 16 listed tools has a delete name. The four line up with what the listing says Claude can do with action items, which is create, update and search them. The search tool uses the plural `search_tasks`, while the other three use the singular `task`.